Three weeks after inviting alumni to speak at career night, a school counselor searches her inbox for the invitation's subject line and finds only some of the replies. Several people changed the subject, a few wrote only "sounds great," and others answered on old threads about unrelated things.

Claude, connected to her inbox through the Gmail integration, understands context and can find related emails even without exact keyword matches. That makes it suited to replies with mismatched subject lines. It does need clear direction about what she is looking for.

After enabling Gmail in the connectors directory and toggling it on in the chat bar, she should tell Claude the original subject line, roughly when she sent it and how many people received it. She should also mention that replies came under different subjects, then ask Claude to find the confirmations.